Code w/ Claude is Anthropic's developer conference. At Code w/ Claude 2026 San Francisco, three kinds of content were recorded: keynotes, demos, and conversations with the teams behind Claude. Anthropic describes these recordings as "ready to replay," so the material from the San Francisco event can be watched after the conference itself.